Zero Data Retention (ZDR) eligibility for Claude's structured outputs is listed as qualified. Structured outputs make a response follow a JSON schema that accompanies the request. Under these terms, neither the developer's prompts nor Claude's outputs are stored. The JSON schema is the one item that gets cached, and it stays for up to 24 hours since last use. Restrictions apply to Covered Models.